**Q: I set `sshHostProgramsPreinstalled` in our local Claude Desktop config file and nothing changed. Typo?**

The location is the problem. `sshHostProgramsPreinstalled` is a Beta boolean that makes Claude Desktop use preinstalled programs on SSH hosts, and the app reads it from device management only. A value in a local configuration file is ignored, and so is one served by a bootstrap server or the Admin Console.

The key entered the configuration reference in v18.19841.1 (2026-12-01), with the JSON path `codeSurface.sshHostProgramsPreinstalled`, though some earlier versions already read it.

Two warnings apply before you deploy it. Fill each SSH host for each release before devices update to that release, or they cannot connect to the host. In Windows machine policy, this key also hides all per-user policy.